A reader who wants the contents of a document in a form that is easier to understand can hand the file to Claude and get a summary back. For PDF files, the route is to upload the PDF and have Claude process and summarize it. Evaluation answers in the Claude Cookbook guide "Retrieval augmented generation", published on July 2, 2024, describe this use of Claude for PDF summarization.